**Getting a sales report in minutes without reformatting data**

A sales leader who needs a quarterly report but doesn't want to reshape spreadsheets by hand can let Claude do the work in Claude.ai. The speed comes from a live link to the company's CRM (its customer relationship management system): Claude reads current metrics straight from that system, looks for trends, and synthesizes them with what it has been told about the business. This is the sales report workflow in Claude.ai, and it depends on the CRM being connected first.